**We set `allowedWorkspaceFolders` in our Claude Desktop configuration. Does that change what I copy when a user gets a new device?**

It adds one item if you run Claude Desktop on third-party (3P) version 20.24353.0 or later. Check each folder listed in `allowedWorkspaceFolders` for a `Claude/Projects` folder that the app created inside it, and copy any you find to the same path on the new device. That folder contains the files the user added to their projects.

This comes on top of the usual items: the application-data directory without its excluded files, the user's Claude files folder, `~/.claude/`, `~/.claude.json`, and the folders and repositories used by projects, scheduled tasks, and Code sessions.